**How do I work out which CAs our MCP tunnel deployments are really using? I was going to run the check once per cluster on whatever's live.**

Once per cluster on live installs will miss some. For a Claude Enterprise MCP tunnel, the list of certificate authorities (CAs) in use comes from printing the CA fingerprint of every install of the tunnel. Stopped installs count, and so do installs that share a cluster or a host with another one.

Address each install individually. On Helm, use that install's own name and cluster context. On Docker Compose, use its own deployment directory. Two Helm installs in one cluster mean two fingerprint prints, for instance. A host that was added to the tunnel uses its first host's CA.

Then compare the finished list with **Certificates** on the tunnel's page.